**Q: Is there a ready-made server for generating Zoom Meeting SDK signatures, so I don't have to write one from scratch?**

Zoom publishes an official auth endpoint sample, `meetingsdk-auth-endpoint-sample`, and the Zoom plugin's zoom-meeting-sdk-web skill points to it. Both Client View and Component View of the Zoom Meeting SDK for Web need a JWT signature from a backend server, and the SDK Secret must never be exposed in frontend code. To set the sample up, clone it, copy `.env.example` to `.env`, put your SDK Key and Secret in `.env`, then install and start it:

```bash
git clone https://github.com/zoom/meetingsdk-auth-endpoint-sample --depth 1
cd meetingsdk-auth-endpoint-sample
cp .env.example .env
# Edit .env with your SDK Key and Secret
npm install && npm run start
```